**Step by step, please: I'm starting a Managed Agents session in the Claude Console and need it to use tools from a server inside our network.**

Assuming your MCP tunnel (research preview on Claude Platform) is already active:

1. Open `platform.claude.com/sessions`, create a session, and select **Create new agent**. That choice lets you edit the MCP server list.
2. Under **MCP servers**, click **MCP server**, open the dropdown menu, and select your tunnel.
3. Enter the **Subdomain**, which your proxy routes to one specific MCP server.
4. Enter the **Path** that the upstream server expects.
5. Read the **Resolves to** line, which shows the exact URL.

The dropdown lists tunnels from the session's workspace that have at least one active certificate. The tunnel doesn't authenticate to your server, so supply any credentials the server requires separately.